With a setup token, an MCP tunnel in Claude Enterprise relies on the setup component of its tunnel stack for certificates. That component creates the certificate authority (CA) and adds it, and it also issues the server certificate and renews it. The CA key is located in the deployment. One duty isn't removed by this option: you still replace the CA in time before it expires.